**The `command` field in text editor tool calls**

`command` is the field that says which operation Claude wants from the Claude API text editor tool. It sits in the `input` of a `tool_use` block (the content block holding a tool request) and takes one of four values: `view`, `str_replace`, `create` or `insert`. Beside it, `path` gives the target file.

```json
{
  "type": "tool_use",
  "id": "toolu_01A09q90qw90lq917835lq9",
  "name": "str_replace_based_edit_tool",
  "input": {"command": "view", "path": "primes.py"}
}
```

The `name` is `str_replace_based_edit_tool` for every operation, so handlers branch on `command`.